# Worked example: one population question through Claude's Wolfram Alpha tool

The Python code in the Claude Cookbook's Wolfram Alpha recipe (April 3, 2024) sets `MODEL_NAME` to `claude-haiku-5-5` and offers Claude a tool named `wolfram_alpha`. The tool's input schema is an object with a single required string, `search_query`, described as "The query to send to the Wolfram Alpha API." This trace follows the question "What are the 5 largest countries in the world by population?"

**The question is wrapped and sent.** Here `client` is the Anthropic Python SDK client and `tools` is the list that holds the tool definition.

```python
prompt = f"""Here is a question: {user_message}. Please use the Wolfram Alpha tool to answer it. Do not reflect on the quality of the returned search results in your response."""
message = client.messages.create(
    model=MODEL_NAME,
    max_tokens=4096,
    tools=tools,
    messages=[{"role": "user", "content": prompt}],
)
```

**The reply asks for the tool.** In the recipe's printed example run, the stop reason was `tool_use`. The content held a text block first and then a `tool_use` block for `wolfram_alpha`, whose input repeated the question word for word:

```json
{
  "search_query": "What are the 5 largest countries in the world by population?"
}
```

**The application picks out the call.** Since a text block came first, selecting by type is what finds the right block.

```python
if message.stop_reason == "tool_use":
    tool_use = next(block for block in message.content if block.type == "tool_use")
    tool_name = tool_use.name
    tool_input = tool_use.input
```

The block's `id` is read later, when the result goes back to Claude.

**The application runs the tool.** Claude only requested the call. The recipe's own code executes it through `wolfram_alpha_query`, its function for sending the query to Wolfram Alpha.

```python
def process_tool_call(tool_name, tool_input):
    if tool_name == "wolfram_alpha":
        return wolfram_alpha_query(tool_input["search_query"])
```